**`INPUTRC` for a self-hosted Managed Agents worker**

`INPUTRC` points the shell behind a worker's `bash` tool at a file that turns off completion, which would otherwise consume each tab character in an agent's command. Store that file outside the working directory, because the agent's file tools could rewrite it there. Two companion settings help commands run as the agent wrote them on a self-hosted Claude Managed Agents server: `histchars=` stops `!` from acting as a history reference, and `HISTFILE=/dev/null` means no history file is read or written. The file contains:

```text
$include /etc/inputrc
set disable-completion on
```